**Choosing a Google Drive API v3 endpoint for tracking modifications**

The google-drive plugin in the anthropics/claude-tag-plugins repository includes an endpoint reference for the Google Drive API v3. This guide matches three needs to the endpoints documented there.

*Finding files or taking a listing.* `GET /files` lists and searches files, and its parameters include `q` and `orderBy`. Calling it repeatedly to detect modifications is re-listing, and the reference points to the changes feed for that purpose.

*Keeping a copy up to date over time.* The changes feed logs every modification that the user can see and is read by cursor, a token that marks a position in the log. According to the plugin's reference, it is the right way to sync incrementally. The endpoint is `GET /changes`, which fetches the changes made since a given cursor. A request must include `pageToken`, the one parameter marked as required. Eight more are accepted:

- `pageSize`
- `includeRemoved`
- `restrictToMyDrive`
- `spaces`
- `driveId`
- `includeItemsFromAllDrives`
- `supportsAllDrives`
- `fields`

The reference advises passing `fields=` on every request to select exactly the response fields needed, because the default field set is minimal.

*Being notified of changes.* Push notifications for the changes feed are set up with `POST /changes/watch`. A similarly named endpoint, `POST /files/{fileId}/watch`, takes a file ID in its path, subscribes to changes through a push channel and needs a publicly reachable webhook. When the interest is the changes feed itself, `POST /changes/watch` is the endpoint to call.